Claude Platform's MCP tunnel is a research-preview feature scoped to a workspace. It links that workspace to Model Context Protocol (MCP) servers in a private network, so that Claude Managed Agents or the Messages API can call them. Its reach does not include claude.ai. Using the same servers there requires a second tunnel, an MCP tunnel in Claude Enterprise, which comes with network requirements and a security model of its own.